When an administrator suspects that some other program holds a developer's Claude apps gateway token, the audit log is the place to look. Requests from Claude Code and Claude Desktop identify themselves with a string that begins with `claude-cli/` or includes `Claude/`, so a string matching neither pattern suggests another program. A match proves less, since any program can copy the string and the gateway has no way to verify which program signs in. The string is recorded as `user_agent` in the developer's `inference` audit events, on gateway servers running Claude Code v2.1.340 or later.